**`apiKey` on the Java builder now means a bearer token**

`apiKey` on the `AnthropicOkHttpClient` builder sends the key as `Authorization: Bearer` in the Anthropic Java SDK for Claude API version `2026-10-21`. A proxy that reads `X-Api-Key` won't find it there. If that proxy has to stay as it is, leave `apiKey` out and set the header directly:

```java
AnthropicClient client = AnthropicOkHttpClient.builder()
    .putHeader("X-Api-Key", apiKey)
    .build();
```